Lindiwe administers accounts and credentials for a small engineering team. A developer who is building document search on the Claude API asks her to get everything ready for turning text into searchable numbers. She assumes that the team's existing Anthropic account covers it.

It doesn't, because Anthropic doesn't currently provide embedding generation. Embeddings are numerical representations of the meaning of text, and the recommended provider is VoyageAI, which has its own setup. Lindiwe takes three steps. First, she signs up for a separate VoyageAI account. Second, she gets a VoyageAI API key, which is free to get started. Third, she adds the key to the project's environment variables by putting this line in the `.env` file:

```bash
VOYAGE_API_KEY="your_key_here"
```

The developer can then create the VoyageAI client in Python and start generating embeddings.